Priya builds a tutoring app whose prompt has several double-brace placeholders. Claude invents good values for them, but they arrive in one long response, and splitting it by line number fails whenever the lengths change.

She can borrow the Python parser from the Claude Cookbook recipe "Generate synthetic test data for your prompt template", which uses `claude-sonnet-5-5` on the Claude API. Each generated value sits in an XML tag named after its variable, so the parser matches tags by name. It searches only from the `<variables>` tag onward:

```python
extracted_variables = {}
for var in variables:
    var_match = re.search(f"<{var}>(.*?)</{var}>", result[result.index("<variables>") :], re.DOTALL)
    if var_match:
        extracted_variables[var] = var_match.group(1).strip()
```

`variables` holds the placeholder names and `result` holds Claude's response. A value is stored, with surrounding whitespace stripped, only when its tag is found. A variable with no match gets no entry in `extracted_variables`.